Claude Code is the product behind tool building at T. Rowe Price, the global investment management firm. Developers there work with it both to build tools and to improve them. The tools support the firm's investment teams and its operating teams. Tool building is one of three areas of Claude use that T. Rowe Price and Anthropic described on September 10, 2026, the others being research and multi-step processes.